**Seeing where two to four people align or may clash**

For a group of two to four people facing a particular situation, Claude users can view an interactive card that lays out points of alignment, possible clashes and the needs of each person. Together these make up the group's relationship dynamics for that situation. The card is one of the key features of Cloverleaf, the personality insights integration in the Claude marketplace.